**Q: How do I tell Claude Desktop's local GitHub connector which GitHub to use? We're on a ghe.com tenant.**

Set the optional `host` field of the connector's `managedMcpServers` entry to the base URL. In Claude Desktop on third-party inference, it accepts a GitHub Enterprise Cloud tenant such as `https://<tenant>.ghe.com` or a GitHub Enterprise Server instance such as `https://github.example.com`. For github.com, leave it unset.

```json
{
  "name": "GitHub",
  "server": "github",
  "clientId": "OAUTH_APP_CLIENT_ID",
  "host": "https://<tenant>.ghe.com"
}
```

HTTPS is required. An address with a port also requires `clientId`, the client ID of a registered OAuth app or GitHub App, so such an address can't rely on the GitHub CLI sign-in.